**What can I do at plain `/v1/environments`, with no ID on the end?**

First week with the Claude Managed Agents API, going over raw HTTP. Also, how do I page through results?

**Answer:** That path is the collection of your environments, the reusable templates that configure session containers, and it supports two operations:

```
POST /v1/environments   # create an environment
GET  /v1/environments   # list environments
```

The list is paginated through two parameters, `limit` and `page`, so write your client to handle more than one page of results. Anything aimed at one specific environment, such as fetching, updating or deleting it, uses `/v1/environments/{id}` instead. Take care with `POST`: on the collection path it creates an environment, and on the ID path it updates one.